**Claude Code hook is listed but never runs**

A hook can be visible in the `/hooks` list of active configurations and still do nothing when the tool call happens, without any warning. Claude Code behaves this way when a tool name is spelled wrong, because the resulting pattern matches no tool and the failure is silent. For a hook that is loaded yet inactive, start by proofreading the tool names in its `matcher` field, which is usually where the problem lies.